Delete Session (Amazon Bedrock), the Claude API beta endpoint that permanently deletes a Managed Agents session, is authenticated with AWS SigV4 in its curl example. Three options handle it:

```bash
--aws-sigv4 "aws:amz:$AWS_REGION:bedrock" \
--user "$AWS_ACCESS_KEY_ID:$AWS_SECRET_ACCESS_KEY" \
-H "x-amz-security-token: $AWS_SESSION_TOKEN"
```

`--aws-sigv4` includes the region and `bedrock`, `--user` passes the access key ID and secret access key joined by a colon, and the `x-amz-security-token` header passes the AWS session token.